**Getting nulls for `course_title` and `badge_issued_at` on some Claude Academy enrollments. Bug?**

Both nulls are expected values in enrollments returned by the Admin API, and each has a specific meaning.

`course_title` normally holds the title of the course in English. It comes back as `null` when that course isn't offered to your organization. In a report, you can fall back to `course_id`, the course's ID, to label such a row.

`badge_issued_at` is the time, in UTC, at which the member received the badge for the course. A `null` there tells you that the member doesn't have the badge. An in-progress enrollment in "Claude Code 101", for example, can show `"badge_issued_at": null`.

Make both columns nullable wherever you store enrollments.